Tournament directors at a chess club want Claude to total a player's points from two rounds, with every calculation written to their own log. The developer chose a hand-written loop for that logging and now wonders whether the function needs an annotated Go struct to describe it.

It doesn't. For a manual loop in the Claude API's Go SDK, a custom tool is an `anthropic.ToolParam` with a name, a description wrapped in `anthropic.String`, and an `anthropic.ToolInputSchemaParam`. The schema's `Properties` field is a map, and each property is a map of its own:

```go
addTool := anthropic.ToolParam{
    Name:        "add",
    Description: anthropic.String("Add two integers"),
    InputSchema: anthropic.ToolInputSchemaParam{
        Properties: map[string]any{
            "a": map[string]any{"type": "integer"},
            "b": map[string]any{"type": "integer"},
        },
    },
}
```

Generating a schema from `jsonschema` struct tags is a feature of the beta tool runner, which is the recommended choice when custom logging, approval or conditional execution isn't needed.